**We run self-hosted Claude Managed Agents on Kubernetes in `gateway` egress mode and upgrade next week. Can I just probe 1.1.1.1 once from any sandbox pod?**

One probe isn't enough, and the pod matters. A sandbox refuses to start if it can connect to an address that should be blocked, so before upgrading in `closed` or `gateway` mode, test every address and port that your mode's startup checks cover. For `1.1.1.1` alone, that means ports 53, 80, and 443.

Use a running sandbox pod in which no session has run a command, and repeat this for each pair:

```bash
kubectl -n cma exec <pod-name> -c worker -- nc -z -w 3 <address> <port> && echo reachable
```

Whenever `reachable` prints, the startup check would fail.